Suppose a team wants Claude Code to refuse a `grep` call and tell Claude to use `rg`. A hook running before the tool call can cancel it and pass Claude the reason by exiting 0 with this on stdout:

```json
{"hookSpecificOutput": {"hookEventName": "PreToolUse", "permissionDecision": "deny", "permissionDecisionReason": "Use rg instead of grep for better performance"}}
```

The explanation Claude receives comes from `permissionDecisionReason`. The cancellation itself comes from the `"deny"` value of `permissionDecision` in the `PreToolUse` hook's output.